**Setting a region's encryption key for a Google Cloud project with curl**

To assign an External Key (an `ekey_...` ID) to the `us` region of a Google Cloud project it has proved it owns, an organization puts a `cmek` object in curl's `-d` body. A `storage` object for buckets can go in the same body or replace it.

```bash
curl https://api.anthropic.com/v1/organizations/providers/google/projects/$PROJECT_NUMBER/data_controls \
    -H 'Content-Type: application/json' \
    -H 'anthropic-version: 2026-10-21' \
    -H 'anthropic-beta: google-managed-data-controls-2026-09-01' \
    -H "Authorization: Bearer $ANTHROPIC_API_KEY" \
    -d '{"cmek": {"type": "enabled", "external_key_ids": {"us": "ekey_01SDCCSbTxrXDpWc1phhtcfK"}}}'
```

Omitted controls and regions keep their settings, and Admin API keys are rejected with `403`. This command calls the Claude API's beta Update Google-Managed Project Data Controls endpoint.